**Granting Claude Tag access by Slack naming convention**

Teams that name Slack channels consistently can skip attaching a Claude Tag bundle to each one by hand. Take incident channels that all start with `inc-`: mapping the pattern `inc-*` to an incident-response bundle means Claude joins every new public channel of that kind with the bundle's access available. Changing patterns, or the bundles on them, is reserved for an Owner of the Claude organization. The feature that links a name pattern to a bundle is called a channel rule.